The address used at AWS Marketplace sign-up hears about two of the three spending stops on Claude Platform on AWS: the usage tier's monthly cap and a workspace spend limit. It gets nothing when an organization spend limit is reached. Organization-level recipients are told about the tier cap and the organization limit, and about a workspace limit if that workspace lists nobody. A workspace that has its own list gets its limit notice there. Both kinds of list are labeled **Email recipients** in the Claude Console.